**Getting a Windows app from launch into a Zoom Video SDK session**

Before a Windows app can take part in a Zoom Video SDK session, it needs an SDK object, obtained with `IZoomVideoSDK* sdk = CreateZoomVideoSDKObj();`. Next it declares a `ZoomVideoSDKInitParams` named `params`, sets `params.domain = L"https://zoom.us"`, and calls `sdk->initialize(params)`. The app's delegate is attached with `sdk->addListener(myDelegate)`, after which `sdk->joinSession(ctx)` joins using a session context. The last step is running the Windows message loop. This order is the pattern taught by the official sample VSDK_SkeletonDemo, as described in the Zoom plugin for Claude.